**Q: I'm a visual person and long chat summaries make my eyes glaze over. When canva-creator finishes a campaign, is there something easier to scan?**

There is. At its final checkpoint, the canva-creator skill in Anthropic's small-business plugin renders the campaign as an HTML artifact. It appears alongside the text summary and never replaces it.

The artifact has three parts. The posting calendar is laid out as a table. Each row carries a per-channel status pill, a small label reading scheduled, drafted or handoff. Each row also has a staged-post panel with the approved caption or email copy and its export PNG link.